Tomás builds a research assistant for a wine importer. He wants the reply to appear piece by piece, and he also wants a small "pondering" light that turns on when the agent starts reasoning at length.

Both come from the `event_deltas[]` query parameter on the beta Stream Events endpoint for Managed Agents sessions in the Claude API. It accepts one or more event types and may be repeated:

```
GET /v1/sessions/{session_id}/events/stream?event_deltas[]=agent.message&event_deltas[]=agent.thinking
```

The two types behave differently. `agent.message` streams `content_delta` fragments, which fill in the reply. `agent.thinking` is start-only: it signals that the agent has begun extended thinking, and the `agent.thinking` event itself concludes it. Tomás can switch the light on at the signal and off at that event. Only previews of the requested types are sent, so omitting one type means no previews for it.